Diego tried to slim down a bloated `CLAUDE.md`, the instruction file Claude Code reads each session, by cutting it into five smaller files and importing them all. The repository looked tidier, but the instructions took up just as much context.

That result is expected. Splitting a `CLAUDE.md` into `@path` imports helps organization, yet it doesn't reduce context, because imported files load along with the `CLAUDE.md` that imports them.

Two approaches do shrink what loads. Path-scoped rules, which are rules files in `.claude/rules/` with `paths:` frontmatter, load instructions only when Claude works with matching files, so Diego's database conventions can wait until database files are involved. He can also trim anything that isn't needed in every session. Each path-scoped rules file should stay within its per-file size limit, since Claude receives only the start of an oversized one.